Advising an owner to wait can be a legitimate action item. Consider an invented business whose paid-social advertising is performing well at USD 18 per lead. The recommendation is to keep spend steady for another month and see whether that cost per lead survives higher volume before scaling. This case comes from the worked example in the growth-pulse skill's output template, in Anthropic's Small Business plugin, which treats an intentional "don't do anything yet" as a genuine recommendation.